**There's an "Organization label" in the dialog where I add my Google Cloud KMS key to Claude. Am I meant to do something with it?**

Yes: compare it with the labels on your key. Both Claude Platform and Claude Enterprise show an **Organization label** in the dialog box for adding a customer-managed encryption key (CMEK). Confirm that your Cloud KMS key carries that label, which has the form `anthropic-org-<ORGANIZATION_UUID>` with the value `true`. Verification fails without it.

Then paste the key's full resource name into **Key resource name** and click **Add**. The name looks like this:

```text
projects/<your-project-id>/locations/<region>/keyRings/<your-keyring-name>/cryptoKeys/<your-key-name>
```

On Claude Enterprise, be certain before you click, because adding a key there can't be undone.